**Claude Code hook is one `.exe` at a fixed path, no variables. Error: `PowerShell started no program`. Fix?**

Drop the inner quotes from `command` and switch to exec form, in which Claude Code starts the program with no shell. This applies to a single `.exe` whose path has no `$`. The program goes in `command` and its arguments go in `args`. If it takes no arguments, write `"args": []`.

```json
{
  "type": "command",
  "command": "C:\\Tools\\guard.exe",
  "args": [],
  "onFailure": "block"
}
```

Keep `"onFailure": "block"`, which requires Claude Code v2.1.295 or later. Without it, the call can go ahead when the program fails, is missing, or times out, so a broken guard would let the call through.